A credit analyst's cash flow model says a chemicals maker is worth roughly twice what similar companies fetch relative to their earnings. He is unsure whether to accept the number or dig in. The DCF command in the financial-analysis plugin of Anthropic's anthropics/financial-services repository treats such a gap as something to investigate. Once the discounted cash flow (DCF) model is done, it tells Claude to compare the EV/EBITDA multiple implied by the DCF with the peer median. EV/EBITDA is enterprise value divided by earnings before interest, taxes, depreciation and amortization, and the peer median comes from 4-6 comparable public companies.

The command's own example reads: "If DCF implies 25x but peers trade at 12x, investigate why." The instruction is to look for the reason behind a large divergence, and the 25x and 12x figures illustrate the kind of gap it means.